A 3D-printing service logs two controls as complete, and the Compliance API's Security posture response shows `attestation` as `null` for both. The developer wonders whether they deserve the same handling.

For a newest stored `attested`, `changed`, or `renewed` activity with `completed`, check the urgent case first. It applies when the activity's `created_at` is later than the first run (the `evaluated_at` of the organization's first 200) and, on the first run that compares the activity, `status` is `failed` with a `current_value`. The Security posture page may show a failing check as Passed, so flag it for review with no wait.

Otherwise the verdict is Expected, with nothing to compare, because the response never shows such an attestation. That holds only if `status` is neither `not_attested` nor `failed` with a `null` `current_value`.